Farah runs support tooling for an online furniture shop. Her Claude API assistant uses one long prompt for everything customers send: delivery questions, assembly help, complaints. Each time she tunes the wording for one kind of message, the answers to another kind get worse.

A routing workflow fits her situation. It is a pattern for building applications with Claude in which incoming requests are categorized first and then sent to a specialized processing pipeline, rather than all passing through a one-size-fits-all prompt. It exists because different types of user requests need different handling approaches.

Farah would define her categories and write a separate prompt template for each. An initial Claude call labels every incoming message with one category, and her server forwards the message to the matching pipeline, which she can optimize for that type of request alone.